**`--fallback-model` when the primary model is not found**

`--fallback-model` configures a model for Claude Code to fall back to. Version 2.1.152 (May 27, 2026) changed the handling of the case where the primary model was not found: Claude Code switched to the configured fallback model and stayed on it for the rest of the session. Earlier versions had failed every request in that situation.